A developer compares a field's listed position with a picture of the page and finds that a box near the top of the form seems to belong near the bottom. The two use different coordinate systems. In the pdf skill of the research-agent demo in anthropics/claude-agent-sdk-demos, the script `extract_form_field_info.py` reports each field's bounding box as `rect`:

```
"rect": ([left, bottom, right, top] bounding box in PDF coordinates, y=0 is the bottom of the page),
```

The four numbers are left, bottom, right and top, in PDF coordinates, where the vertical axis starts at the bottom of the page. The skill's FORMS.md tells Claude to convert these PDF coordinates to image coordinates when it analyzes the PNG page images to determine the purpose of each form field.